# Planning Memo: The Year Ahead for a Support Assistant on Claude Sonnet 5

**To:** Product and engineering leads
**Subject:** Scheduling the move off `claude-sonnet-5`

**Where the model stands.** The support assistant runs on Claude Sonnet 5, released on June 30, 2026. Its lifecycle status is Active (legacy), which means that it still serves requests but is no longer the current Sonnet. Retirement will come no sooner than June 30, 2027. That date is the earliest possible one, not an announced shutdown day.

**Why a move is on the roadmap.** Claude Sonnet 5.6 is now the current Sonnet model, and developers on Claude Sonnet 5 are advised to consider migrating. A migration guide covers what changes between the two, and the team should read it before estimating the work.

**What carries over.** The base price stays at $2 for input and $10 for output per million tokens (MTok). The context window remains 1M tokens and the maximum output on the synchronous Messages API remains 128K tokens.

**What needs retesting.**

1. Default effort on the Claude API falls from `high` to `medium`. Effort steers how deeply the model thinks, so calls that never set it will run at a different level.
2. Adaptive thinking, in which the model decides how much to think, becomes always on in Claude Sonnet 5.6.
3. The reliable knowledge cutoff advances from January 2026 to October 2026.

**Effect on the bill.** The assistant reads its product manual from the prompt cache, and cache read rates vary by model. Claude Sonnet 5 bills a read at 10% of the base input price, or $0.20 per MTok. Claude Sonnet 5.6 bills 5%, which works out to $0.10 per MTok.